**After I closed my Anthropic client, my app's shared thread pool turned out to be shut down. I passed it to `completionExecutor`, but I assumed I still owned its lifecycle.**

The client shut it down, and that's by design. In the Anthropic Java SDK, `completionExecutor` sets the executor that starts async requests, processes responses and runs chained callbacks. If what you pass is an `ExecutorService`, closing the client shuts it down.

For that reason, the executor shouldn't be shared with other clients or with the rest of your application. Create one just for the client, for example with `Executors.newCachedThreadPool()`, or with `Executors.newVirtualThreadPerTaskExecutor()` on Java 21 or later, and keep your application's pool separate.